# Briefing: what an anthropic-sdk-rust contributor must report by hand

The CLAUDE.md of Anthropic's anthropic-sdk-rust repository names several things that automation won't establish and that a contributor has to state.

**Breaks that CI misses.** Where CI runs the `detect-breaking-changes` job, it checks generated tests from a base against your branch. Most breaks in hand-written API escape it, as do all changed defaults and all newly rejected inputs, so you call those out yourself.

Reading the job's result requires knowing its base. That is the `breaking-change-baseline` tag if the repository has one and `main` otherwise, and with neither the job skips. In a repository that keeps a separate branch for the next release, a branch with its own commits is compared from the commit where it left that branch, so an existing break doesn't fail it. A `breaking-change-baseline-<name>` tag on one of your own commits makes that commit the base.

**Runtime type checks.** Under the "parse, don't validate" rule, a check such as `typeof`, `isinstance` or `instanceof` is justified only where the code can't proceed without knowing the type, for instance an error code that must be a string to dispatch on. Before adding one, find the real input that reaches it and whether the rest of the SDK checks the same value, then name both in the PR description. Being more idiomatic or more robust doesn't count as a reason, and neither does a review bot's finding.

The rule doesn't cover a `null` check on an optional value, a value deciding a security or permission question, a tool runner parsing a model's tool input into the tool's declared type, or a read into an error body that may not be an object and would otherwise throw.